**New to dev containers here. How do I get Claude Code installed in mine? Is there something from Anthropic that I can just paste into a config file?**

Yes. Anthropic's GitHub repository anthropics/devcontainer-features provides a Dev Container Feature that installs the Claude Code CLI. To use it, add the feature to your `devcontainer.json` file with this block:

```json
"features": {
    "ghcr.io/anthropics/devcontainer-features/claude-code:1.0": {}
}
```

The key inside `features` is the feature's identifier, `ghcr.io/anthropics/devcontainer-features/claude-code:1.0`, and the value shown in the repository's README is an empty object, `{}`. Copy the identifier exactly, including the `:1.0` at the end.